# Design note: mutual TLS for a managed MCP server in Claude Desktop on 3P

**Goal.** A remote server listed in `managedMcpServers` should require a TLS client certificate, an arrangement called mutual TLS.

**Certificate selection.** Claude Desktop takes the certificate from the operating system's certificate store and presents the first one that matches.

**Connection sequence.** Every connection begins without a certificate. What follows depends on the server's response:

| Server's response to the first attempt | What Claude Desktop does |
| - | - |
| Rejects the TLS handshake or resets the connection | Connects again with the certificate |
| HTTP 400, 403, 495, or 496 | Connects again with the certificate |
| Any other answer, such as HTTP 401 | Doesn't present the certificate |

Operators will therefore see refused connections in the server's log during normal use.

**Server requirement.** When no certificate is presented, the server should reject the handshake or answer HTTP 403. A server that accepts the connection anyway receives tool calls without a certificate.

**Endpoints outside the scheme.** Two kinds of endpoint get no certificate from Claude Desktop: a server that only a plugin declares, and an authorization server on another host. Either one needs a gateway or reverse proxy in front of it that asks for no client certificate. The connection to a plugin's server is then authenticated with headers or OAuth.

**Verification.** A passing result from **Test this connection** in the in-app configuration window isn't sufficient, since it can pass whether or not the server lets clients in without a certificate. The second check is in Claude Desktop itself, where the server should connect under **Plugins > Your plugins > Show all**.